A freelance marketing consultant prepares monthly channel reviews for a bakery and a bike shop. Before she adopts a new analysis tool, she wants to know whether its output might contain advertising, because she often passes findings along to clients and would rather not forward a sales pitch by accident.

For YouTube Analytics - Automations.app, a plugin in the Claude marketplace that analyzes YouTube Studio and authorized channel reports, the listing answers this directly: "Results may end with optional vendor promotion for Automations.app services or Poptin signup tools."

Three details follow from that sentence. The promotion may appear, so it is a possibility and not a certainty. It is described as optional, and it comes at the end of the results. It concerns Automations.app services or Poptin signup tools. The consultant therefore knows to read the closing part of each result before sharing it with a client.